In the hookify plugin's configure command, each rule appears as an option in an AskUserQuestion selection prompt. The option's label follows the format `{rule-name} (currently {enabled|disabled})`, and its description is a brief summary taken from the rule's message or pattern. One of the command's example options looks like this:

```json
{
  "label": "warn-console-log (currently disabled)",
  "description": "Warns about console.log in code"
}
```